**`hook_event_name` in the Python Agent SDK**

`hook_event_name` is the field that names the event behind a hook input in the Python Agent SDK (`claude-agent-sdk`). It is typed as a `Literal` with one fixed value per input type:

| Input type | `hook_event_name` |
| :- | :- |
| `PreToolUseHookInput` | `"PreToolUse"` |
| `PostToolUseHookInput` | `"PostToolUse"` |
| `PostToolUseFailureHookInput` | `"PostToolUseFailure"` |
| `UserPromptSubmitHookInput` | `"UserPromptSubmit"` |
| `StopHookInput` | `"Stop"` |

All five of these types extend `BaseHookInput`, the `TypedDict` of fields shared by every hook input.

```python
class UserPromptSubmitHookInput(BaseHookInput):
    hook_event_name: Literal["UserPromptSubmit"]
    prompt: str
```